**Screen reader support in Claude Code for VS Code**

Screen reader support for the transcript was added to Claude Code in VS Code in version 2.1.236. It provides live announcements for four kinds of events: replies, permission requests, errors and status changes. It also adds per-turn heading navigation. The changelog tags this entry `[VSCode]`, marking it as a VS Code change.